Sometimes a Claude Agent SDK agent should keep task list nudges, file-changed notes and the skill list, yet stop `@` file mentions from being expanded into content. `CLAUDE_CODE_DISABLE_ATTACHMENTS` is too broad for that. With the narrower switch, Claude is handed the mentioned paths plus a note to read them using its file tools, so every file read shows up as a tool call to `PreToolUse` hooks. That switch is `CLAUDE_CODE_DISABLE_FILE_MENTIONS=1`, and it requires Claude Code v2.1.299 or later.